**`claude gateway --check config`**

`claude gateway --config <file> --check config` checks a config file for the Claude apps gateway without starting the gateway. Claude Code 2.1.334 added it on December 1, 2026. Replace `<file>` with the config to check:

```
claude gateway --config <file> --check config
```

The release changed real starts too: a bad managed policy is reported before the gateway connects to Postgres.